**Case study: searching a bike shop's help articles with `voyage-4`**

A bike shop keeps short help articles and wants a customer's question to surface the most relevant one. The developer chose embeddings, vectors that capture a text's meaning, from Voyage AI by MongoDB, and worked in Python.

She ran `pip install -U voyageai`, which matters because a model API key from MongoDB Atlas requires version 0.3.7 or later. With the key exported as `VOYAGE_API_KEY`, the prototype was short:

```python
import numpy as np
import voyageai

vo = voyageai.Client()

documents = [
    "Inflate tires to the pressure printed on the sidewall.",
    "Oil the chain after riding in the rain.",
    "The workshop opens at nine on weekdays.",
]
doc_embds = vo.embed(documents, model="voyage-4", input_type="document").embeddings

query = "How much air do my tires need?"
query_embd = vo.embed([query], model="voyage-4", input_type="query").embeddings[0]

similarities = np.dot(doc_embds, query_embd)
print(documents[np.argmax(similarities)])
```

Three details shaped the code. First, `embed()` receives a list of strings, so the lone question goes in as a one-item list and its vector comes out at position 0. The function has a few other arguments, none of which the prototype used. Second, the two calls differ in `input_type`: the articles are the searched material and get `"document"`, while the customer's question gets `"query"`. Third, ranking took nothing beyond NumPy. Voyage AI normalizes embeddings to length 1, which makes the dot product the same as cosine similarity, and `np.argmax` returns the index of the highest score.

Her next step was RAG (retrieval-augmented generation) with a vector database. For that she turned to the detailed RAG recipe in the Claude Platform cookbook at https://platform.claude.com/cookbook/third-party-pinecone-rag-using-pinecone.